Claude Fable 5.2, Claude Opus 5.6, Claude Sonnet 5.6 and Claude Haiku 5.5 share the same size limits: a context window of 1M tokens and a max output of 128K tokens on the synchronous Messages API. Their base prices, given as input / output per million tokens, differ:

- Claude Fable 5.2: $8 / $40
- Claude Opus 5.6: $4 / $20
- Claude Sonnet 5.6: $2 / $10
- Claude Haiku 5.5: from $0.10 / $0.50